**Typing an agent loop that uses the beta client**

A Python loop that calls `client.beta.messages.create` handles tool definitions, conversation history and tool results, and each list can be annotated. Anthropic's quiet-agent reminder example, a beta pattern that runs on `model="claude-opus-5-6"` with `max_tokens=16000`, shows which annotation fits which list. Tool definitions are declared as `tools: list[BetaToolParam]`. The conversation is `messages: list[BetaMessageParam]`. The answers to Claude's tool calls are `results: list[BetaToolResultBlockParam]`. All three are the Anthropic SDK's beta types.